# Troubleshooting the Python code in "Using Haiku as a sub-agent"

These entries concern the Claude Cookbook recipe in which Claude Haiku 5.5 sub-agents extract data from Apple's 2023 earnings release PDFs and Claude Opus 5.5 writes the answer.

**`import fitz` cannot be resolved.** The package name differs from the import name: `fitz` is how the recipe imports PyMuPDF. Run the recipe's install line, `%pip install anthropic IPython PyMuPDF matplotlib`. The same line installs the Anthropic Python SDK, after which `from anthropic import Anthropic` and `client = Anthropic()` create the Claude API client.

**`pdf_paths` has fewer than four entries.** At least one download failed. The download function makes its request with a 60-second timeout, and for any status other than 200 it prints a message and returns `None`:

```python
def download_pdf(url, folder):
    response = requests.get(url, timeout=60)
    if response.status_code == 200:
        file_name = os.path.join(folder, url.split("/")[-1])
        with open(file_name, "wb") as file:
            file.write(response.content)
        return file_name
    else:
        print(f"Failed to download PDF from {url}")
        return None

with ThreadPoolExecutor() as executor:
    pdf_paths = list(executor.map(download_pdf, pdf_urls, [folder] * len(pdf_urls)))

pdf_paths = [path for path in pdf_paths if path is not None]
```

The downloads run concurrently through `ThreadPoolExecutor`, and the last line drops every `None`. A bad status therefore shortens the list without stopping the program. Look for "Failed to download PDF from" in the output to identify the URL.

**A plain string is needed, but `response.content` holds blocks.** After `client.messages.create(...)`, the recipe extracts the text by filtering on block type and joining what remains:

```python
"".join(block.text for block in response.content if block.type == "text")
```

Blocks of any type other than `"text"` are left out of the resulting string.